A front-end developer is sketching an internal page with one table row for each thing a role is allowed to do. The designer asks him how many columns to draw and what to call them.

The example response for List Compliance Role Permissions, an endpoint of the Claude Compliance API, suggests the layout. Its `data` array holds a permission entry with three fields:

```json
{
  "action": "claude_code",
  "resource_id": "a1b2c3d4-e5f6-4789-a012-3456789abcde",
  "resource_type": "organization"
}
```

Three columns cover that entry: `action`, `resource_id` and `resource_type`. For the mock-up's first row he can copy the sample values, in which the `action` is `claude_code`, the `resource_type` is `organization`, and the `resource_id` is `a1b2c3d4-e5f6-4789-a012-3456789abcde`. These values come from a single sample entry, so they illustrate the shape of a permission and are not a full list of possible values.